**IT told us to "turn on memory first" before the Claude Desktop switch to Claude Enterprise. Where is that, and why does it matter?**

Do it before the migration steps: open claude.ai in a browser, sign in with your company account, and turn on memory in your settings. Then continue with quitting Claude Desktop and signing in to Claude Enterprise.

Memory matters because of **Notes from Cowork**, which appears in **Settings > Privacy > Import** after the move from your cloud provider. You can add those notes to your memory only while memory is on. If IT didn't ask you to do this ahead of time and memory is still off, turn it on in your settings after you sign in, then use **Add to memory**.